When a request for content needs to become a working editorial brief, six elements can be spelled out: audience, objective, constraints, source needs, conversion intent and measurable acceptance criteria. In the Claude marketplace plugin Content Writer Skills - Automations.app, the Agent Skill that converts a request into a brief with those elements is content-brief-builder.